A company offering an AI gateway on Amazon Bedrock has three clients that don't fit its standard onboarding checklist. A publisher already has a profile it intends to keep, a startup buys raw API access, and a helpdesk vendor offers Claude to its own customers.

All three want Enterprise Frontier Safeguards (EFS), which keeps retained prompts and responses in customer-controlled storage. Each needs a different adjustment to its user profile, the record that identifies an end customer to Anthropic.

For the publisher, the gateway marks the existing profile as eligible and skips creating a new one. For the startup, it sets the profile's access type to `passthrough`, the value for an end customer that buys API access from the platform. The helpdesk vendor gets two user profiles, because EFS applies only to its internal use and does not extend to the traffic it serves to its own customers.